Claude Duet, the Anthropic app where Claude works as a proactive agent, can set up, design and manage a user's Shopify store. It does this with the connectors and plugins in the Claude Marketplace. In its article introducing Claude Duet, Anthropic described a richer visual editor as "coming soon". That editor will let users design their storefront and preview it before anything goes live.